**We're on a seat-based Claude Enterprise plan. I figured the analytics endpoints work the same for everyone, so can I divide cost by usage to get our token rates?**

Possibly not. On seat-based Claude Enterprise plans, both endpoints of the Usage and Cost Analytics API, `GET /v1/organizations/analytics/cost` and `GET /v1/organizations/analytics/usage`, reflect usage credits only. The fallback of dividing cost amounts by matching token counts may therefore fail to produce per-token rates for your organization. Anthropic's current Pricing page is the first place to get per-model rates and multipliers. If you can't fetch it and can't derive rates from the reports, ask whoever knows your current rates, or say that you need them if you are auditing for someone else. Avoid filling the gap with remembered prices.